A developer inherits a restaurant-booking assistant with no handover notes. The outbound request logs show calls to `claude.googleapis.com`, a host he hasn't seen before, with paths that finish like this:

```text
.../invoke/v1/messages
```

That host identifies Claude Models on Google Cloud (Anthropic managed), the offering in which Anthropic operates the Claude API and you reach it through your Google Cloud project. Three features of the URL confirm it. The host is `claude.googleapis.com`, the URL includes the workspace ID, and it ends in a Claude API path such as the one above.

Knowing this tells him how to edit the requests. The format matches the Claude API, with `model` in the body and an `anthropic-version` header. Had the URLs ended in `:rawPredict` on an Agent Platform host, the assistant would instead be on Claude Models on Google Cloud (Google managed).